**How to list message batches and inspect the results with the Anthropic Ruby SDK**

List methods in the Claude API return their results in pages. The steps below use the message batches list in Ruby.

**1. Request a page.** Its items are in `data`, so a single one can be read by index.

```ruby
anthropic = Anthropic::Client.new
page = anthropic.messages.batches.list(limit: 20)
batch = page.data[0]
puts(batch.id)
```

**2. Let the SDK walk the pages.** Every list response carries an auto-paginating iterator. `auto_paging_each` requests further pages when it needs them.

```ruby
page.auto_paging_each do |batch|
  puts(batch.id)
end
```

**3. Or step through pages yourself.** For finer control, ask `#next_page?` whether more exists and fetch it with `#next_page`.

```ruby
loop do
  page.data&.each { |batch| puts(batch.id) }
  break unless page.next_page?
  page = page.next_page
end
```

**4. Inspect an item.** Response objects, like parameter objects, inherit from `Anthropic::Internal::Type::BaseModel`. Bracket syntax, `obj[:prop]`, reads any field, including one that the SDK does not know about. Pattern matching in the form `obj => {prop: prop}` destructures known fields.

```ruby
puts(batch[:id])
batch => {id: id}
```

**5. Convert or compare it.** The same base class supplies `#to_h`, `#deep_to_h`, `#to_json` and `#to_yaml`, and it pretty-prints instances as well as classes. Equality is structural, which means `==` is true for two responses that hold the same values.